An instructor preparing a coding bootcamp lesson builds a demo weather app in which Claude averages temperatures by running scripts on a server. Her draft slide says that nothing from the run is kept once the reply comes back, and she wants to confirm the claim before class.

The slide needs correcting. The demo uses the Claude API's code execution tool, which runs in server-side sandbox containers whose data is retained for up to 30 days. That data includes execution artifacts, uploaded files and outputs. The tool is accordingly not eligible for zero data retention, and it is not eligible for HIPAA either. Both statuses apply to `/v1/messages` requests that include the `code_execution` tool, such as one with this entry:

```json
{"type": "code_execution_20250825", "name": "code_execution"}
```

Her slide can add that files the tool creates in the Files API persist until deleted.